**Could someone paste a known-good Go snippet that reads all members of an Anthropic organization? I keep stitching fragments together and I'm not sure I have every piece.**

There are three pieces in the Go SDK: create the auto-paging list, loop over it, and check for an error afterwards. This uses the Admin API, which manages the organization itself:

```go
users := client.Beta.Organization.Users.ListAutoPaging(ctx, anthropic.BetaOrganizationUserListParams{Limit: anthropic.Int(10)})
for users.Next() {
	user := users.Current() // ...
}
if err := users.Err(); err != nil { /* handle */ }
```

`ListAutoPaging` takes the context and a typed params struct, with `Limit` wrapped in `anthropic.Int(10)`. `users.Next()` advances across page boundaries, and `users.Current()` returns the member at the current position. Keep the final `users.Err()` check, since that is where the pattern handles errors.